**No HIPAA option for a school or district in Claude**

A school or district administrator who opens Organization settings > Data and privacy may find no HIPAA option there. That is expected for Claude for Teachers organizations, where HIPAA configuration isn't available. Student data in Claude for Teachers is handled with FERPA-configured protections, and two documents govern it: the K-12 Data Processing Agreement and the K-12 Terms of Service.